What goes in the Gemfile is the open question for a developer adding itinerary drafts to a Ruby tour-booking app, which will call Claude Opus 4.6 on Amazon Bedrock's `bedrock-runtime` endpoint. The Anthropic Ruby SDK needs two lines:

```ruby
gem "anthropic", "~> 1.0"
gem "aws-sdk-bedrockruntime"
```

The `~> 1.0` constraint keeps `anthropic` on the last major version before API version `2026-10-21`. Claude models numbered 4.6 or lower don't support that API version on Bedrock, and because the latest SDK sends it by default, an upgraded gem can lead to 400 errors.

A third gem with a similar name serves a different purpose. The example that lists available models needs AWS's Bedrock client, so a developer who runs it adds `gem "aws-sdk-bedrock"` alongside `aws-sdk-bedrockruntime` in the same Gemfile.